A DevOps engineer's nightly job reports that the company's encryption key is healthy every time the test request returns HTTP 200. One morning he opens the raw log and finds the word "failure" in a response that the job had marked as passing.

The job calls Validate External Key, a beta organization endpoint of the Claude API, and a failed validation can arrive with HTTP 200. The example 200 response for the endpoint is itself a failure:

```json
{
  "error": "error",
  "status": "failure",
  "type": "external_key_validation"
}
```

Whether the encrypt/decrypt roundtrip against the customer's KMS (key management service) key succeeded is stated in the `status` field, not in the HTTP status code. He should change the job to parse the body, pass only when `status` is `success`, and record the `error` message when `status` is `failure`.